Each time a volunteer coordinator opens the home page of a charity's staff portal, six panels request Claude course records at once. On busy mornings several panels fail, although the charity's other admin calls go through, and the code retries immediately.

The failures are 429 errors, meaning that the organization sent too many requests. The Claude Academy enrollments endpoint, `GET /v1/organizations/academy/enrollments`, has a rate limit of its own besides the Admin API's rate limit, so staying under the general limit isn't enough.

On a 429, the portal should read the `retry-after` header, wait that number of seconds, and then try again. It should also send one request at a time. A single background job can fetch pages in sequence, using `limit` values up to 1,000 to need fewer requests, and the six panels can read from the stored result.